**Backend clients and tests of the reference `SessionStore` adapters**

Each TypeScript reference `SessionStore` adapter for the Claude Agent SDK, which stores session transcripts in an external backend, depends on one client library and has two kinds of tests. Live tests are gated by environment variables.

| Adapter | Client | Unit tests | Live test variable |
| --- | --- | --- | --- |
| S3 | `@aws-sdk/client-s3` | in-process mock | `SESSION_STORE_S3_*` |
| Redis | `ioredis` | in-process mock | `SESSION_STORE_REDIS_URL` |
| Postgres | `pg` | constructor only | `SESSION_STORE_POSTGRES_URL` |

The Postgres unit tests are the narrowest of the three, since they exercise nothing beyond the constructor.